A shared plugin is a Claude plugin that another member of your organization shares with you, which members can do on Team and Enterprise plans. It appears in your list of plugins at claude.ai/customize/plugins/yours and remains there for as long as that person shares it. A share can arrive already turned on, or it can stay off until you act. If it's off, open the plugin and turn it on.